**Do I have to restate every field to adjust a catalog model?**

No. A self-hosted Claude Managed Agents server retains the built-in value of each field that an operator omits for a model already in its catalog. An operator who wants only a different `effort_default` on such a model writes that one field under the model's ID. The same mechanism also introduces models that the catalog lacks. Both kinds of entry go in `models.settings`, a setting with no environment variable.